A furniture-design tool brings its own encryption key, and its developer is scripting the setup on Claude Platform on AWS. She has added the key and is hunting for the step that confirms it is valid. Customer-managed encryption keys (CMEK) are handled by the Admin API's external key endpoints at `/v1/organizations/external_keys`. On AWS, these register, get, list, update and delete keys, and validation happens when a key is attached to a workspace. Her script's next step is therefore the attachment.

The flow differs on Claude Models on Google Cloud (Anthropic managed). The same path there supports create, get, list, update and delete, while verifying and attaching a key follows the CMEK setup procedure for Google Cloud KMS. On either platform, requests use that platform's credentials and base URL instead of the usual Admin API credentials.